**Q: What does the pull request for a StockPilot workshop solution look like?**

The submit-solution skill, an instruction file for Claude in the GitHub repository anthropics/cwc-workshops, opens it with this `gh` command:

```bash
gh pr create --title "Workshop solution — <name>" --body-file -
```

The body follows a template with two sections:

```markdown
## My decomposition

- Subagent approach: <callable_agents | spawn_subagent | inline | other>
- Final eval score: <NN>%
- Tools I dropped: <list>
- Skills I enabled: <list>

## Workshop feedback

**Hardest part:** <their answer>

**One thing I'd change:** <their answer>

**Anything else:** <free text — leave blank if nothing>
```

"My decomposition" summarizes the technical result: subagent approach, final eval score, tools dropped and skills enabled. "Workshop feedback" holds the hardest part, one thing to change and anything else. Claude fills the template from the attendee's earlier answers and from the diff and score it reviewed with them.